**We already receive Zoom webhooks for meeting updates. Am I right that we should still have a way to poll in case delivery falls behind or breaks?**

Yes, as a fallback. The partner-built Zoom plugin in anthropics/knowledge-work-plugins covers this in its "Meeting + Webhooks + OAuth Refresh Orchestration" guide, which recommends adding a reconciliation worker. That worker polls the meeting status over Zoom's REST API if webhook lag or failures are detected, so the polling is tied to a detected problem. The regular path in the guide's design remains webhook-driven: the app verifies the signature, enqueues the event, and a projection worker updates meeting state.